**Calendly in the Claude Marketplace**

Calendly has a listing in the Claude marketplace on claude.com, headed by the line "Manage scheduling and access meeting recaps." The listing carries an "Add to Claude" button, and it presents Calendly as a way to handle scheduling and meetings from within Claude.

The description covers two kinds of work. The first is arranging meetings. According to the listing, a user can create and update Event Types, share scheduling links, adjust availability and book meetings, and does so "through simple conversations." The second is looking back at meetings. The listing says that a user can find and summarize meeting recaps, revisit key decisions and action items, and access transcripts, "all without leaving Claude."

Below the description is a list headed Tools, which names the individual Calendly operations included. Each name has a prefix for the kind of Calendly object involved, then a hyphen, then an action. Four tools deal with Event Types themselves, the items that the listing says users can create and update:

- `event_types-create_event_type`
- `event_types-update_event_type`
- `event_types-list_event_types`
- `event_types-get_event_type`

Two of the four names match the wording of the description directly: the "create" and "update" actions correspond to the claim that users can create and update Event Types. The other two are named for listing Event Types in the plural and getting one in the singular. All four share the prefix `event_types`, written with an underscore between its words and separated from the action by a hyphen.